Listing `/*` on a Claude Tag authorization server connection won't let Claude reach `/graphql`, because the asterisk there stands for nothing but an actual `*` in the path. Letter case counts as well: the request's path has to use the same capitalization as the listed entry. These matching rules govern the **Allowed API paths** setting in federated agent access, and they explain some 403 errors beginning "request blocked: this credential lists allowed API paths".